**`read_reason` and other open-ended types**

`read_reason` appears in each message read from the Safety Cases API (beta) as an object with a `type`:

```json
"read_reason": { "type": "safeguards_review" }
```

`safeguards_review` may not remain the only value you see, because Anthropic can add types. The same holds for `actor`, the recorded sender, and for `content_unavailable_reason` inside `details`. Code that reads a Safety Case's flagged messages should accept types it doesn't recognize in all three fields.